**Preparing a server before file bytes start arriving (Inference hooks)**

Two options exist for a Claude Enterprise organization whose AI security server has a small request body limit. The team can raise the limit to 64 MiB, the most that an Inference hooks request of any kind ever reaches, with no compression applied. Alternatively, an Owner can reduce **Largest file size (MB)** until upload requests (file frames) stay within the server's limit, although prompt frames don't shrink as a result. One of these must be done before an Owner turns on **Send file content**. File checks are in beta.